`cloud` environments in Claude Managed Agents (beta) give an agent a cloud sandbox: a Linux container, isolated and hosted on infrastructure that Anthropic manages. Programming languages, databases and utilities are already installed in it, so the agent can use them immediately with no installation step. The published list of pre-installed software and the sandbox specifications describe `cloud` environments only. A self-hosted sandbox runs on the developer's own infrastructure and contains whatever the developer's worker provides.